"Orchestrate Subagents at Scale with Dynamic Workflows" is recipe 08 of the Claude Agent SDK cookbook in anthropics/claude-cookbooks, in the notebook `08_Dynamic_workflows.ipynb`. It shows how to trigger dynamic workflows from the Agent SDK. In a dynamic workflow, Claude writes a JavaScript orchestration script for the task, and a runtime executes it across a fleet of parallel subagents in the background. The goal is to scale beyond what one context window can coordinate. The recipe contrasts subagents and workflows by who holds the plan: the model's context or a deterministic script.